Keys created at admin.claude.com can delete projects in the new projects experience in any organization under the parent organization, using the Claude Compliance API. Most older keys that work across all organizations have the same reach. The reach is smaller for a Compliance Access Key created in claude.ai after June 2026, which deletes these projects only in the organization where it was created.